**For my cost forecast I treat every token reported by Claude's `count_tokens` as a billed token. Is that sound?**

It can overstate the billed amount. A count from the `messages/count_tokens` endpoint might include tokens that Anthropic adds automatically for system optimizations. Those system-added tokens are not billed: billing reflects only your own content. So the counted total and the billed input tokens aren't guaranteed to be the same number. The count is also an estimate, and the actual input tokens used when the message is created can differ from it by a small amount. The endpoint remains useful for managing costs ahead of time, provided the forecast allows for both effects.